**What reporting data can I pull out of Zoom Virtual Agent through the API? Do any of those calls use POST?**

None of them do. The Report tag of the Zoom Virtual Agent API has five operations, and every one is a GET request whose path begins with `/virtual_agent/report/`. They cover engagements, query details, variable details, surveys and transcripts. The summaries and operation IDs abbreviate the product as ZVA, short for Zoom Virtual Agent, as in "Get ZVA engagements". According to the Virtual Agent reference in the partner-built Zoom plugin for Claude, the API's POST, PUT and DELETE operations all belong to its other tag, Knowledge Management.